**"Remember for this channel" in Claude Tag**

A "remember for this channel" message sets how Claude Tag (Claude in Slack) behaves in a Slack channel. You state the behavior you want and ask Claude to remember it:

```text
@Claude remember for this channel: keep replies short, and format digests as tables
```

Later sessions in that channel start from what you saved. In this example, they begin with the instruction to keep replies brief and to lay digests out as tables.